**Letter case in Windows paths and Claude Code workspace trust**

On Windows, Claude Code versions earlier than v2.1.286 could refuse a background session in a directory whose trust dialog you had already accepted. The trigger was a trust record stored with the path's letters in a different case. Moving to v2.1.286 or a newer release resolves the problem. The error those versions displayed in this situation was `Workspace not trusted`.